Is installing Node a prerequisite for evaluating a Claude-powered weather-briefing service? Its maintainer asks because the production box runs only Python, while his colleague's laptop has `bun` and nothing else.

The Claude API skill's eval starter script, `runner-scaffold.mjs`, and its report builders, `build-report.mjs` and `build-report-lite.mjs`, run under `node` or `bun`, whichever is on PATH. The colleague can use `bun` as is.

Having neither runtime is common in Python-only projects, and the workflow does not ask the user to install one. The runner, which is the program that sends each test case through the app and grades the output, gets written in the project's own language instead. It has to produce the same output files as the scaffold and keep the scaffold's properties, including the harness-integrity gate that only the user can approve.